Queues, APIs, batch interfaces and screen maps show how a legacy system connects to others, while schemas, copybooks, DDL and ORM configs reveal where it keeps data. An assessment notes both, together with the languages, frameworks and runtime versions in use, the build system and manifest locations, and test presence with a rough coverage signal, each item supported by file evidence. In the code-modernization plugin for Claude Code, this is the technology fingerprint step of the `modernize-assess` command.